**Version pinning for self-hosted runners**

Pinning holds a Claude Code self-hosted runner fleet (public beta, Team and Enterprise plans) on a single version. With images, build the image with a pinned version; on a bare host, install a specific version and disable auto-updates. Before pinning, confirm the version supports every model your sessions use. The 5.6 models, for example, need v2.1.354 or later. If a model requires something newer, the server rejects its requests with "Claude Code does not support this model", and that error names the minimum version.